Concurrency and packing are the two agent-loop efficiency levers for a Claude API job that must finish sooner as a whole. Concurrency means running independent tasks at the same time, and rate limits then become the bound on speed. Packing means placing several items in one request, which changes what the model reads and therefore needs a quality check on the project's eval.